**Q: Where's the JSON schema for MCP state handles? I've been hunting for the wire format.**

There isn't one. In SEP-2567, the Model Context Protocol (MCP) proposal created on 2026-03-11, explicit state handles are not a new protocol construct, and they have no schema or wire format. They are a tool-design pattern: a tool such as `create_basket()` returns an identifier like `basket_id`, and later tools such as `add_item(basket_id, ...)` accept it. What SEP-2567 changes in the protocol is the removal of sessions. With sessions gone, handles are the way a server expresses state that spans calls. SEP-2567 is a Final, historical record, and the current MCP specification and its changelog are authoritative.